A podcast network has a back catalog of transcripts and wants show notes for each. The developer's homemade thread pool fires calls and tracks which reply belongs to which episode. She would prefer to submit everything at once with a label on each item.

Claude's Message Batches API does this asynchronously at 50% of standard prices. In the Python SDK, each item is a `Request` pairing a `custom_id` label with Messages parameters:

```python
import anthropic
from anthropic.types.message_create_params import MessageCreateParamsNonStreaming
from anthropic.types.messages.batch_create_params import Request

client = anthropic.Anthropic()

message_batch = client.messages.batches.create(
    requests=[
        Request(
            custom_id=f"episode-{i}",
            params=MessageCreateParamsNonStreaming(
                model="claude-opus-5-6",
                max_tokens=16000,
                messages=[{"role": "user", "content": f"Write show notes: {t}"}]
            )
        )
        for i, t in enumerate(transcripts)
    ]
)
print(message_batch.id, message_batch.processing_status)
```

The returned batch exposes `id`, used later for polling and fetching results, and `processing_status`. Each result comes back carrying its `custom_id`.